After clearing every tenant-wide write permission, Oskar noticed that one analyst at the insurance brokerage still had `Mail.ReadWrite` listed against her name, and he could find no way to remove it in the portal.

He was looking at the **User consent** tab on the **Permissions** page of **M365 MCP Server for Claude**, the Microsoft Entra app behind the remote Microsoft 365 connector for Claude Desktop on 3P. That tab shows permissions granted to individual users, whereas **Admin consent** shows those approved for the whole tenant. The Microsoft Entra admin center can't revoke the individual grants. To remove a write scope (a permission that lets Claude act, not only read) listed on **User consent**, Oskar uses Microsoft Graph or PowerShell, following Microsoft's article "Review permissions granted to enterprise applications".